# Troubleshooting: 400 Errors When Updating a Federation Rule

**Applies to:** the Claude API's beta Update Federation Rule call, `POST /v1/organizations/federation_rules/{federation_rule_id}`, made with an `org:admin` OAuth access token (Admin API keys are refused). A federation rule binds an external OIDC identity to Anthropic. The fields named below appear in the rule object that a successful update returns.

**Setting `workspace_id` fails.** Workspace enablement appears in three places on the rule: `applies_to_all_workspaces` (a boolean), `workspace_id` (one string) and `workspace_ids` (a string array). Sending `workspace_id` replaces a single existing enablement, and it is rejected with 400 when the rule is enabled for more than one workspace. Use the `/federation_rules/{federation_rule_id}/workspaces` sub-resource in that case.

**Turning off `applies_to_all_workspaces` fails.** The value `false` is rejected with 400 if no workspace would remain enabled.

**A small edit fails on a shared issuer.** The rule names its issuer twice, as `issuer_id` and `issuer_name`. For GitHub Actions, GitLab, Buildkite, Terraform Cloud and Google, the tenant-identity requirement is re-checked on every update. Look at the rule's `match` object, whose fields are `audience`, `claims` (names mapped to strings), `condition` and `subject_prefix`. It must constrain tenant identity through an identity-bearing claim, a tenant-pinning subject prefix such as `repo:YOUR_ORG/...`, or a CEL condition that references an identity claim such as `claims.repository_owner`. If the stored match does not, send a conforming `match` in the same request. It replaces the whole previous object, and all populated fields must pass.

Switching issuers is not a way around this, because `issuer_id` is immutable and no update can change it.